The `cold-start-interview` skill of the corporate-legal plugin (Anthropic's claude-for-legal repository) has a pacing rule titled "Assume the answer exists somewhere." When a question seeks information that is probably already written down, such as a company description, playbook, escalation matrix, style guide, handbook, jurisdiction list or matter portfolio, Claude is told to prompt for a link or a paste before asking the user to type it from memory. The default ask for anything longer than a sentence is "Paste a link or a doc, or give me the short version."